PHI, or protected health information, keeps an internal organization (the one for staff use of Claude) from getting Enterprise Frontier Safeguards (EFS, in beta). On Claude Platform, accepting the terms opens EFS only to organizations that don't process PHI, and a Business Associate Agreement (BAA) with Anthropic makes no difference to that rule. HIPAA readiness is a related blocker: after it's enabled it can't be disabled, and an organization with it on can't get EFS.